**When nobody answers a page-severity finding**

A bot reply, further alert traffic or a passive emoji under a serious finding does not show that a person has taken it. In Anthropic's On-Call Kit, only an explicit human affirmative counts: writing "on it" or "ack", or using the team's designated reaction. If none arrives within the number of minutes the team has chosen, the page-severity finding moves one step up the ladder to the next handle. That happens a single time and does not repeat. ONCALL.md, the kit's policy file, calls this rule the escalation timeout.